A real estate agent locked the Claude app behind Face ID. Now she wants to add the showing checklist Claude made to her Home Screen, and Claude isn't in the Add Widget list.

iOS hides the widgets of apps that require Face ID or Touch ID. To get custom widgets from Claude for iOS back in the list, she touches and holds the Claude icon, then taps "Don't Require Face ID."

Two similar symptoms have other causes. If Claude is in the Add Widget list but the Widgets entry isn't, she should update to iOS 26.4 or iPadOS 26.4 or later and update the Claude app. If she sees "This widget isn't available for this account," her plan doesn't include widgets. Custom widgets are in beta on the Pro, Max, and Ultra plans.